**I'm new to Google Cloud and only have access to our one project. The setup command from Anthropic's Verification Portal fails with “do not belong to a permitted customer”. What do I ask for, and from whom?**

Go to the admins of your Google Cloud organization. Ask them to permit this project to grant a role to Anthropic's verifier service account. You don't have to hunt for that account, since the command you ran names it. Once they've made the change, run the same command again.

Your admins may reply that their domain-restricted sharing policy, the rule limiting IAM grants to organization members, can only allow entire organizations. In that case, your Anthropic account team can supply the ID that the admins need to allow.